When Anthropic has verified a developer's identity, the Claude marketplace can show that developer's plugin with the developer tier Verified. One listing that carries this tier belongs to a Java code intelligence plugin found in both the Engineering category and the Code category. The plugin in question is MSApps Java LSP, made by MSApps.